**Q: I assumed each hit from Claude's web search tool would include readable page text I could log. All I see is a URL, a date and a blob. What are these?**

In a Messages API response, each `web_search_result` item includes four pieces of data. `url` is the address of the source page, `title` is that page's title, and `page_age` says when the site was last updated. The blob is `encrypted_content`, encrypted content that you must pass back to the API in multi-turn conversations.

```json
{
  "type": "web_search_result",
  "url": "https://en.wikipedia.org/wiki/Claude_Shannon",
  "title": "Claude Shannon - Wikipedia",
  "encrypted_content": "EqgfCioIARgBIiQ3YTAwMjY1Mi1mZjM5LTQ1NGUtODgxNC1kNjNjNTk1ZWI3Y...",
  "page_age": "April 30, 2025"
}
```

For logs, `url`, `title` and `page_age` are the readable fields. Store `encrypted_content` unmodified for follow-up requests.